**Q: In the metrics-review skill, is "Areas of Concern" simply the list of metrics that missed target?**

No, missed targets are only part of it. In the review that the metrics-review skill of Anthropic's Product Management plugin defines, Areas of Concern covers what needs attention: metrics missing targets or trending negatively, early warning signals before they become problems, and metrics where the team lacks visibility or understanding. A metric could land there because nobody can explain its behavior.

The companion part, Bright Spots, records what is going well. It includes metrics beating their targets, positive trends to sustain, and segments or features showing strong performance.